When Claude needs to see problems in Swift code as they appear, jump to where something is defined, locate the places that refer to it, or check its type, a Claude marketplace plugin covers those tasks. The plugin's listing names them as instant diagnostics, go-to-definition, find references and type info, all delivered in real time via SourceKit-LSP. That plugin is called Swift LSP.